In a build pipeline for an appliance maker, a Rust step asks Claude to write a product's user manual and saves it to disk. The engineer streams the request and has left in a loop whose body is empty, on the theory that every event must be pulled out by hand before the result is ready.

That loop can be deleted. Iterating over events is optional for a stream in the Claude API Rust SDK. An application that needs only the complete message creates the stream with `accumulate()`, which makes it build the final message, and goes straight to `final_message()`:

```rust
let mut stream = client.messages().create_stream(params).accumulate().await?;
let message = stream.final_message().await?;
```

No `try_next()` call appears. Streaming is still the right choice for a long manual, since `create()` fails before sending, with the default timeout, when `max_tokens` is above 21,333. The SDK does not retry a stream after it starts.